Two partners in a landscaping firm keep all their planning in Notion, while a neighbor who runs a candle shop works in Canva. Each wants the monthly promotion plan in the place they already use.

The content-strategy skill in Anthropic's Small Business plugin supports four stored output preferences of this kind: docx, md, notion and canva. In each case Claude is told to deliver the same 30-day brief content in that form.

For docx or md, the brief arrives as a DOCX or markdown file. For notion, it becomes a Notion page created through the connector, at a named destination and never overwriting. For canva, it becomes a Canva Doc created through the Canva connector, a new design each run, named with the date, with tables turned into lists. The landscapers' existing pages stay intact, and the candle maker gets a dated document each time.